**A Walk Through the saas-msa-review Memo**

The memo that the saas-msa-review skill in Anthropic's claude-for-legal repository asks Claude to produce borrows the vendor-agreement-review structure, which already carries the privilege header. A SaaS-specific part follows the standard playbook checks.

The template opens with a Bottom line (can sign, need to fight for X first, or walk, with one sentence on why) and then covers AI and machine learning rights. Six finding headings follow, beginning with auto-renewal:

```markdown
### Auto-renewal
**Renewal date:** [date]
**Notice window:** Cancel by [date] ([N] days before renewal)
**Renewal price mechanism:** [as written]
**Playbook fit:** [within position / deviation / not addressed]
**Flag for renewal-tracker:** [yes — and the record the tracker needs]
```

Statute can also bear on this topic. The skill's jurisdiction delta check says that California, New York (GBL §527-a) and Illinois (815 ILCS 601) set specific consumer/B2B notice requirements and that other states vary, and it tags the point `[jurisdiction — verify]`.

Price escalation comes next, then data exit, which the template calls "the one the business owner should read." The SLA heading may be marked as skipped when the service is not business-critical. Subprocessors and service changes close the list.

Each SaaS-specific finding receives two ratings, an approach called dual severity. Legal risk runs Critical, High, Medium, Low. Business friction runs Blocks deals, Slows deals, Confuses customers, Invisible. According to the skill, data-exit, auto-renewal and price-escalation findings are the likeliest to be Low on the first scale and at the top of the second: the clause is enforceable, but it is why a customer can't leave or a renewal surprises finance. Such findings are surfaced at their business-friction severity.